**Code review: deny rules in a Claude Code settings file**

A deny rule prevents Claude Code from using a tool or a matching call. The change under review adds these:

```json
{
  "permissions": {
    "deny": [
      "Bash(*)",
      "Bash(command:rm *)",
      "Agent(model:opus)"
    ]
  }
}
```

**`Bash(*)`.** This is equivalent to the bare `Bash` and matches every Bash command. As a deny rule, either form removes the tool from Claude's context. Since the goal is only to stop `rm`, drop this line.

**`Bash(command:rm *)`.** The `Tool(param:value)` form can't target a tool's primary content field, and for Bash and PowerShell that field is `command`. A compound command could bypass such a rule, so Claude Code ignores it and prints a startup warning. Write `Bash(rm *)`. The same restriction covers `file_path` on Read, Edit, and Write, `path` on Grep and Glob, `notebook_path` on NotebookEdit, and `url` on WebFetch. Use `Read(./path)` or `WebFetch(domain:host)` for those tools.

**`Agent(model:opus)`.** Valid, because `model` is a direct field of the Agent tool's input. Fields nested in an object or array can't be named, and on built-in tools the value must be a string, number, or Boolean. Be aware that the comparison uses the literal input before normalization, so the alias `opus` matches and a full model ID doesn't. `Skill(skill:<name>)` deny rules are the exception, matching a skill under any of its names, including its alias or display name.

**On also gating worktrees.** Each rule names one parameter, so add `Agent(isolation:worktree)` as a second rule.